**A line in the review workflow that only looks redundant**

Inline review comments in the Claude Code GitHub Action depend on an MCP server that starts under one condition: the workflow itself must allow the server's tool. It can be tempting to delete that allowance, since the `allowed-tools` frontmatter of the code-review skill already names the tool. Keep it anyway. The action checks `--allowedTools` inside `claude_args` for `mcp__github_inline_comment__create_inline_comment`.

```yaml
with:
  claude_args: '--allowedTools "mcp__github_inline_comment__create_inline_comment"'
```